**Q: I came across a plugin called Abency in the Claude marketplace, but the page is in Spanish. What is it for?**

Abency is a plugin that connects Claude to a marketing agency. Its listing is at claude.com/marketplace/plugins/abency, under the tagline "Gestiona todas las marcas de tu agencia desde Claude", which means "manage all your agency's brands from Claude". According to the listing, a single connection is enough to manage every one of the agency's brands in natural language, without opening any dashboard. The work it covers includes creating and scheduling social media posts, keyword research and SEO tracking, querying Google Search Console, and analyzing Google Ads and Meta Ads.